**Reaching a public API that needs no key**

Ingrid plans events and wants Claude, tagged in a Slack channel, to run a script against an open weather API. Her admin wonders whether he must invent a dummy key to let the call through.

He doesn't. Claude Tag's Agent Proxy, the network boundary around Claude's sandbox, forwards a request without a credential in two cases:

- The destination is an allowed domain that applies to the channel, it is requested with an HTTP method and path its domain entry allows, and it either matches no credential or takes priority over one.
- The network access setting of the environment that the scope's sessions run on allows the host, and no domain entry limits that host.

The admin can add the weather host as an allowed domain whose entry permits the script's method and path. A blocked domain can still stop the request.